**Q: What specifically did Rakuten's team see Claude Fable 5 do that earlier models didn't?**

Yusuke Kaji's team at Rakuten cited three behaviors in Anthropic's July 2026 article. First, Claude Fable 5 re-checked its own assumptions: when the state of a task changed midway, it noticed and corrected a wrong assumption before acting on it. Second, it returned to first principles at each step, re-validating against the original intent without being told, which was a course-correction Kaji used to make himself. Third, it matched the team's taste, meaning its judgment on ambiguous calls lined up with theirs even with minimal guidance. These were the team's own observations of how Fable 5 differed from its predecessors.